A machine learning engineer maintains a second model that grades her coding agent's output, and she wonders whether such a component is permanent.

At Spotify it was not. Honk, Spotify's agent for automating code changes, once included an LLM judge, a model that checked whether output was as intended. Niklas Gustavsson, Spotify's Chief Architect and VP of Engineering, told Boris Cherny on Office Hours that the judge was very important in the first iterations. It raised the success rate on pull requests from roughly 20–30% to 80%, figures he qualified with "if I remember the numbers correctly."

Spotify later removed the judge. Gustavsson said the agent and models, going back to Claude 3 or 4, got good enough that it was no longer needed: the models caught up, and so did the agent harness.